Job title, industry, location and company size are among the criteria by which a user can look up contacts and companies in Sprouts.ai's business-to-business (B2B) prospect database. These searches are made as natural language queries, and other criteria beyond those four are also available. The Claude marketplace listing that offers this search is Sprouts Data Intelligence.